`programs.efs` is the field on a customer's user profile that a platform reads to track that customer's approval status for Enterprise Frontier Safeguards (EFS). In C# and Go the field is named `Programs.Efs`. The platform retrieves every customer's user profile on a schedule and reads this field each time. Status change events can prompt an earlier check, but they don't cover every change, so the scheduled retrieval stays in place even when events are set up.